**Design note: what the path policy of `AgentToolContext` covers**

In self-hosted sandboxes for Claude Managed Agents (beta), the Python, TypeScript and Go SDK helpers run tool calls inside an `AgentToolContext`. The context sets the working directory, carries the path policy, and is able to fetch the session's skills. This note covers the path policy.

**Widening reach.** The file tools are `read`, `write`, `edit`, `glob` and `grep`. They work within the working directory, and `allowed_roots` (TypeScript `allowedRoots`, Go `AllowedRoots`) names further directories that they may reach.

**Blocking changes.** `read_only_roots` (TypeScript `readOnlyRoots`, Go `ReadOnlyRoots`) names directories where modification is refused. For any path under one of them, `write` and `edit` decline the call.

**Memory stores.** A session's attached memory stores appear as local copies under `/mnt/memory/<store>/`. A design built on `EnvironmentWorker`, the helper that handles polling, setup and tool runs end to end, need not list these directories. The worker puts every memory store directory of the session into `allowed_roots`. For stores attached with `access: "read_only"`, it also puts the directory into `read_only_roots`.

**The limit of the policy.** All of this is a guardrail for the file tools. It is not a sandbox, and `bash` is not constrained by it. That matters because the standard toolset, returned by `beta_agent_toolset_20260401(env)` in Python, contains `bash` next to the five file tools. A directory listed in `read_only_roots` is protected from `write` and `edit`, but the listing places no restriction on a shell command. A design that needs to restrict what `bash` can touch cannot rely on these two options.